**Keeping a wiki index in step with report titles**

Henrik keeps a hand-edited wiki page that lists his university department's Claude usage analyses. It drifts: titles change without notice, and old analyses he had struck off reappear.

Two activity types in the Compliance API's feed explain the drift for Smart Reports, the aggregate analyses of an organization's usage. `claude_insights_report_renamed` is recorded when a report gets a new name. `claude_insights_report_unarchived` is recorded when an archived report is restored to the organization's default report list. Either action can come from an organization admin or from the delegate who ran the report, that is, a member allowed to run reports on a limited scope. Henrik can check for both whenever he updates the wiki:

```http
GET /v1/compliance/activities?activity_types[]=claude_insights_report_renamed&activity_types[]=claude_insights_report_unarchived
```